Back from six weeks of leave, a buy-side analyst finds that one of his holdings reports soon. He needs to catch up on what happened and what to listen for on the call.

Two short lists on page 2 of the earnings-preview-single skill's report cover this. The skill ships in the S&P Global partner plugin in the anthropics/financial-services repository on GitHub. "Themes to Watch" has 3-5 forward-looking bullets for the upcoming report, each 1-2 sentences at most, on what management needs to deliver, what could surprise, and what the bears are focused on. "Recent News & Developments" has 3-5 bullets of material news from the last 60 days, one line each, giving the date, the headline and a brief impact assessment. The skill limits that news list to items that could affect the upcoming print or guidance.